"Who can give me a credential, and where do they click?" asks a developer at a veterinary clinic chain, who is writing a service that reads the company's Claude Enterprise data programmatically.

The credential is a Compliance Access Key for Claude's Compliance API, which must already be enabled. Only organizations in a Claude Enterprise tenant can have these keys. The organization's primary owner or an organization owner creates one:

1. Sign in to claude.ai.
2. Open the API settings page at claude.ai/admin-settings/api-access, listed as **API** under **Organization settings**.
3. Find the **Keys** section and click **Create key**.
4. Name the key and select one or more scopes, the permissions it carries, such as `read:compliance_activities`.
5. Click **Create**.

A key made on this page covers one organization. Claude Console is the wrong place to look, since Compliance Access Keys are not created there.